**Claude apps gateway and server-side Auto mode checks**

A Claude apps gateway, the gateway server included with Claude Code, doesn't let you turn off Claude Desktop's **Server-side Auto mode checks** setting. Devices that it configures follow the default, so their sessions ask the model provider to review Claude's actions. Leave the key `inferenceGatewayAutoModeServerChecks` out entirely: the Claude apps gateway doesn't start if a `desktop` block holds it, and a copy of the key in a device's managed profile has no effect.